**Drafting rules for suggested AI policy language**

When the policy-monitor skill of the AI Governance plugin (`ai-governance-legal`) finds a gap between an organization's AI policy and its practice, it drafts text to close the gap. The skill's premise is that AI policy language is unusually prone to becoming outdated: the field moves fast, and vague language ages better than specific commitments. Claude is given these standards.

| Do | Avoid |
|---|---|
| Write "AI-assisted" | Naming specific models that will change |
| Write "automated or AI-assisted decisions" | Technical descriptions |
| Commit only to what the team can keep | "we always have a human review AI outputs" |
| Make disclosure text readable by the employee or customer it affects | Text that is only legally accurate |

The human-review sentence in the third row is the skill's own cautionary example. It is broken the moment one automated workflow ships.

Voice comes from the existing policy. Claude is told to read the actual document and match its voice and style.

Placement is never left open. Every suggestion names the section that it should be added to, and where the right section doesn't exist, Claude suggests creating it and drafts the header.

A last rule separates extending a position from changing it. If the policy position is genuinely changing, the draft says so explicitly. The skill's model sentence is: "This update reflects that we now use AI in [new category] — the previous language did not cover this."